Marta, a freelance web developer, has just run Claude Code's guided setup for auto mode, and a proposed list of trusted places is on her screen. She wonders whether she now has to copy it into a configuration file herself, and if so, which file.

No copying is needed. The command she ran, `/auto-mode-setup`, drafts `autoMode.environment` entries, which tell the auto mode classifier which repos, buckets, and domains she trusts. Per Anthropic's Claude changelog, when she accepts the draft, Claude Code writes it to this file:

```
~/.claude/settings.json
```

Her acceptance is the step that leads to the write. The benefit is that it saves writing those entries by hand: the command has already drafted them from her project and her recent sessions in it, and Claude Code puts the accepted draft into the settings file.